**`client.beta.sessions.events.send_` with hashes in Ruby SDK v2**

`client.beta.sessions.events.send_` takes events written as hashes in the same form as before in Claude Ruby SDK v2 (API version `2026-10-21`), and each hash still needs its `type`:

```ruby
client.beta.sessions.events.send_(
  session.id,
  events: [{type: "user.message", content: [{type: "text", text: "Hello Claude!"}]}]
)
```

Model instances differ: a required one-value `type:` now has a default, so `Anthropic::Beta::Sessions::BetaManagedAgentsTextBlock.new(text: "Hello Claude!")` is enough. The `type:` keyword of `client.beta.sessions.resources.add` can be omitted too.